**Providers where conversation content reaches Anthropic-operated infrastructure**

Microsoft Foundry, the Claude API, Claude Platform on AWS, and Claude Models on Google Cloud (Anthropic managed) are inference providers for Claude Desktop on third-party (3P). With any of these four, conversation content reaches Anthropic-operated infrastructure no matter which of the app's connections to Anthropic are turned off. On Microsoft Foundry, the reason is that the Claude models behind the inference endpoint run in an Anthropic-operated service. Keys such as `disableEssentialTelemetry` leave that data path unchanged.